After an agent calls tools one after another for a long stretch, its next Claude API request may miss the prompt cache with no warning. The turn added over 20 positions, so the new breakpoint's backward search ended before reaching the earlier entry. A turn loaded with text or image blocks can do the same. Keeping the marker within 20 positions of the last block cached in the prior turn avoids the miss, and so does inserting an intermediate `cache_control` breakpoint every ~15 positions.